Participants, the Institutional Review Board (IRB) and the sponsor are to be told promptly, with the reason(s), whenever a study ends prematurely or is temporarily suspended, and the Principal Investigator is the person who informs them. How enrolled participants are handled after a premature termination is covered separately, in Section 7, Study Intervention Discontinuation and Participant Discontinuation/Withdrawal. Both points come from Section 10.1.2, Study Discontinuation and Closure, of the FDA clinical protocol template included in the clinical-trial-protocol skill in anthropics/healthcare.